**Q: `.asResponse()` versus `.withResponse()` in `@anthropic-ai/sdk`: which one when?**

Both are methods on the `APIPromise`, the promise type that most Anthropic TypeScript SDK methods return, and both expose the raw `Response` from `fetch()`.

Choose `.asResponse()` for custom parsing or streaming logic. It returns as soon as the headers of a successful response arrive and leaves the body unread for you.

```typescript
const response = await client.messages
  .create({
    max_tokens: 1024,
    messages: [{ role: "user", content: "Hello, Claude" }],
    model: "claude-opus-5-6"
  })
  .asResponse();
console.log(response.statusText);
```

Choose `.withResponse()` when you need the parsed data together with the raw `Response`. It reads and parses the body first, except for `stream: true` or a file download.

Neither hands back an error response for inspection. On an error status, both throw an `APIError`.